# Decision guide: GitHub trigger or API trigger for a Claude Code scheduled task

Claude Code cloud scheduled tasks (formerly routines; research preview; Pro, Max, Ultra, Team and Enterprise plans) start when a trigger matches. Besides a schedule, a task can have a GitHub trigger, which reacts to repository events, or an API trigger, which gives the task its own HTTP `/fire` endpoint. Four questions help in choosing between them.

**Does the work begin with a repository event?** A GitHub trigger fits. When a matching event occurs on a connected repository, a new session starts automatically.

**Must one event's session carry on from the previous one?** A GitHub trigger won't do that. Claude Code doesn't reuse sessions across events, which means two updates to a pull request lead to two sessions that are independent of each other.

**Does every run of the task open a new project thread?** If so, rule out the GitHub trigger, since GitHub events can't start such a task. A schedule trigger or an API trigger is the alternative.

**Is the repository busy?** GitHub webhook events count against hourly caps at two levels, the task and the account. Once a limit is passed, further events are dropped until the window resets, so some matching events in a burst may start no session.

When the answers point to the API trigger, for example because an alerting system or deploy pipeline should start the run, note who can use it. The `/fire` endpoint is available only to claude.ai users, and it is not part of the Claude Platform API surface. A single task can also combine several triggers.